**Q: Our Anthropic org came from a Google Cloud Marketplace signup. Good enough for offering EFS to customers?**

It isn't. To offer Enterprise Frontier Safeguards (EFS, in beta) on Claude models on Google Cloud (Google managed), your Anthropic organization must be on the Claude Console, created as a company and not through Google Cloud Marketplace. You also need the Organization Admin role in that organization.

On the Google side, you need a project where you hold the Owner role. That project must carry no production traffic and must be used only for end customers (the customers you serve Claude to) who have EFS. If you use domain-restricted sharing or VPC Service Controls, talk to your Anthropic account team before you start.